**`code_challenge_methods_supported` for Claude connectors**

`code_challenge_methods_supported` is a field in an authorization server's metadata that tells OAuth clients which PKCE methods the server accepts. For the authorization server behind a remote MCP server used in Claude, the MCP authorization spec requires the field to advertise S256:

```json
"code_challenge_methods_supported": ["S256"]
```

With this entry in place, spec-compliant clients can verify support before they start the flow. It complements the separate requirement that the server actually support S256 PKCE, which Claude uses on all of its authorization requests.